**Briefing: Anthropic's Advice to "Reduce and Inventory What You Expose"**

**Context.** This recommendation comes from Anthropic's guidance "Preparing your security program for AI-accelerated offense," which draws on what its security teams and researchers observed while using frontier AI models to secure real codebases and systems.

**Principles.** Anthropic names two. An organization cannot defend systems it does not know about, and the smaller the exposed surface, the less there is to attack.

**Knowing what is exposed.** The guidance asks for a current inventory of every internet-facing host, service, and API endpoint. Attackers can run automated reconnaissance, so the defender's inventory should be at least as accurate as theirs. Inventoried systems should also be included in penetration tests (pentests) and red-teaming.

**Tools for the inventory.** Searching a public internet-wide scan index for the organization's own IP ranges and domains reveals the view available to an attacker's reconnaissance. Cloud assets can be listed with native tools that already exist, namely AWS Config, Azure Resource Graph, and GCP Asset Inventory. In Anthropic's words, "the work is in querying them."

**Reducing what is exposed.** Two actions shrink the surface:
- Unused systems should be decommissioned, since legacy services with no clear owner are typically also unpatched.
- Each remaining service should expose as little as possible. Network ingress should be denied by default, and API surface area should be limited to what is actually required.

**Where AI helps.** Identifying unused code is tedious, and Anthropic observes that AI models are good at tedious tasks. Given read access to a codebase and its traffic logs, a model can list endpoints that have no callers and have not received traffic. It can then explain what removing each one would affect.